**The return value of `handle(event)`**

`handle(event)` returns True when the turn is over in the Python reference client for Claude Managed Agents with async tools. Its last branches are:

```python
elif event.type == "session.error":
    print(f"Session error: {event.error.message}")
elif event.type == "session.status_idle":
    if event.stop_details:
        print(f"Stopped early: {event.stop_details.type}")
    return event.stop_reason.type != "requires_action"
return event.type == "session.status_terminated"
```

An error is printed and reading continues, because the agent's scripts can stay open. `stop_details` signals an early stop such as a refusal. An earlier branch prints the `text` blocks of `agent.message` events, which never end the turn either.